`client.beta().organization().service_accounts().workspaces()` manages which workspaces a service account is a member of. In the Anthropic Rust SDK this beta resource has `list`, `add` and `remove`. The first two use `/v1/organizations/service_accounts/{service_account_id}/workspaces`, with GET for `list` and POST for `add`. `remove` calls `DELETE /v1/organizations/service_accounts/{service_account_id}/workspaces/{workspace_id}`. Awaiting each method gives these types:

```text
list(WorkspaceListParams)      -> Page<BetaServiceAccountWorkspaceMember>
add(WorkspaceAddParams)        -> BetaServiceAccountWorkspaceMember
remove(WorkspaceRemoveParams)  -> WorkspaceRemoveResponse
```